For a chess coaching site, the developer turned on step-by-step reasoning with a fixed token allowance on Claude Haiku 4.5, and now wants the engine-evaluation function to be called on every move. In the Claude Messages API these two settings conflict. Manual extended thinking, set with `thinking: {"type": "enabled"}`, doesn't allow a forced tool call on any Claude model, so changing models while keeping it won't help. Only the `tool_choice` types `auto` and `none` are supported with it, and `any` and `tool` are not. The workable request uses `auto` and says in the prompt when to use the tool:

```json
{
  "model": "claude-haiku-4-5-20251001",
  "max_tokens": 16000,
  "thinking": { "type": "enabled", "budget_tokens": 10000 },
  "tool_choice": { "type": "auto" },
  "tools": [
    {
      "name": "evaluate_move",
      "description": "Returns the engine's score for a chess move.",
      "input_schema": {
        "type": "object",
        "properties": { "move": { "type": "string" } },
        "required": ["move"]
      }
    }
  ],
  "messages": [
    { "role": "user", "content": "Call evaluate_move before commenting on a move. I opened with e4." }
  ]
}
```